**Why does Claude Mythos Preview reject my request with "The conversation must end with a user message"? My JSON is valid.**

The syntax is fine; the problem is the last turn. Your `messages` list ends with an assistant message, a technique called prefill, where you write the start of the reply yourself. Claude Mythos Preview and Claude 4.6 and later models don't support it, and they return a 400 `invalid_request_error`:

```text
This model does not support assistant message prefill. The conversation must end with a user message.
```

Remove the prefilled assistant message so that a user message comes last. To shape the reply without prefill, you have three options: structured outputs on models that support it, `output_config.format`, or instructions in the system prompt.